**Q: On Linux, what limits user namespaces in Anthropic Sandbox Runtime (srt) when there's no seccomp helper?**

Bubblewrap takes over the job, in a narrower form. The seccomp helper is the srt component whose filter normally stops a sandboxed command from creating namespaces. It drops out of the chain when `allowAllUnixSockets` is set or when no helper exists for the architecture. In that case srt passes bubblewrap `--disable-userns`, which refuses a new user namespace with `ENOSPC` (`No space left on device`) and refuses nothing else.

Three conditions must hold: bubblewrap is 0.8.0 or later, it is not installed setuid, and `enableWeakerNestedSandbox` is off. Where the flag cannot be used, nothing limits namespaces, and srt logs a warning once per process.